**A research subagent's pane stays blank while the lead agent types**

Picture an interface with one pane for the lead agent and one for a research subagent, both fed by the session-level stream of a multiagent Claude Managed Agents (beta) session. Only the lead pane fills in word by word, because that stream previews the primary thread alone and never receives a child thread's previews. The fix is another connection for the second pane: open the subagent's thread stream and add `event_deltas[]=agent.message`, the parameter that requests incremental text. Treat what streams in as provisional until the buffered `agent.message`, the authoritative record, arrives.